**p99 on our Claude API agent is ugly, median is fine. Which optimization do I grab first?**

None yet. Pull the slow tasks and work out why those particular ones are slow. The typical wait and the slow tail (the small share of tasks that take far longer than the rest) respond to different latency levers, a lever being any change that might shorten the wait. A change chosen for the typical task can therefore miss your outliers.

Two unbilled places to look are the per-call timestamps and `usage` objects in your logs, rolled up per task, and the agent loop code. Once you can say what the slow tasks have in common, pick the change that addresses that cause.